**Which Python SDK release brought Claude 4, files, code execution, MCP and web search**

Calling Claude 4 models from Python, working with the Files API, running the code execution tool and using the MCP connector all became possible in the Anthropic Python SDK through a single release on 2025-05-22, which was version 0.52.0. Web search for the Claude API did not ship in that bundle. It had already arrived on 2025-05-07 in the preceding release, version 0.51.0.